**Tool Builder and Co-Creator: same group or not? (Claude Academy, "AI Fluency for Creative Work")**

Not the same group. The Claude Academy course "AI Fluency for Creative Work" describes five AI roles and divides them by a single question: whether AI-generated material appears in the final work the audience encounters. Tool Builder sits on one side of that line together with No AI and Consultant. Co-Creator sits on the other side together with Medium. The split is therefore three roles against two, and Tool Builder and Co-Creator fall on opposite sides. Lesson 7, "AI roles as Delegation outcomes", covers the grouping.